The browser use tool and the computer use tool are what the beta browser and computer toolsets in the Python and TypeScript SDKs run. With the browser use tool, Claude navigates, reads and interacts with webpages; it has member tools and a `browser_state` block. With the computer use tool, Claude receives desktop screenshots and uses the mouse and keyboard; it consists of 17 tools, works with coordinates and is subject to image limits. Each tool has security considerations of its own.